# Troubleshooting: Auto mode stalls or fails with Microsoft Foundry after February 16, 2027

These symptoms concern Claude Desktop on 3P (Claude Desktop with a third-party inference provider) on Microsoft Foundry. Auto mode has a safety check review Claude's actions, and the check built into Claude Code, which runs the app's sessions, ends on February 16, 2027, at 18:00 UTC.

**Actions wait for approval or don't run.** Once the built-in check is gone, this is the outcome for an action that needs a review and doesn't receive one from the provider. Sessions that do get the provider's review behave as before. To see which case applies, start a Code session in Auto mode on one device with the affected model and look at the diagnostic report. You want a `verdict` line with no `no_verdict` line. The test is meant to be run before the end date, once for each model that users can select.

**A test result says to check a gateway.** For Foundry this means the proxy configured with a base URL key, such as `inferenceFoundryBaseUrl`, if you use one.

**Changing Server-side Auto mode checks makes no difference.** That is expected, because the **Server-side Auto mode checks** setting does nothing with Microsoft Foundry.

**Turns in Auto mode fail.** Look at the app version. After the check ends, Auto mode turns can fail on versions earlier than 19.9903.1, so every device should be on 19.9903.1 or later beforehand. Administrators who install Claude Code on SSH hosts themselves should update those hosts ahead of the desktop app.